Kwame maintains a homegrown token service that his logistics startup wrote years ago for one trusted backend application. The company now plans to put a shipment-tracking Model Context Protocol (MCP) server behind it over HTTP, and many kinds of assistant applications will connect. He hopes the old service can stay as it is.

In MCP terms his token service would be the authorization server, the component that issues access tokens for use at the MCP server. The MCP authorization specification, version 2026-07-28, states that authorization servers MUST implement OAuth 2.1, with appropriate security measures for both of OAuth's client types, confidential clients and public clients.

A service that speaks a custom token scheme, or that protects only one of the two client types, falls short. Kwame needs to bring it up to OAuth 2.1 for both types or use an authorization server that already complies.